**Will rerunning setup overwrite the certificate authority that our Claude Enterprise MCP tunnel already has?**

Setup keeps a certificate authority (CA) that it finds already stored, so leave that storage in place. On Helm and Argo CD, keep the `mcp-tunnel` Secret. On Docker Compose, keep the `data/` directory. Either one can hold a CA that is already on the tunnel.

On Docker Compose, `data/` is also where setup writes its CA and the proxy's server certificate. On Helm, `helm uninstall mcp-tunnel -n mcp-tunnel`, used when only a failed revision 1 exists, keeps the Secret. An install with another install name uses that name in place of `mcp-tunnel`. A research preview tunnel follows these instructions only on release 3.0.0 or later.